The Claude Academy collection "Claude for small business" lists six short tutorials that run from 4 to 7 minutes. Three take 4 or 5 minutes and cover first steps: "Getting started with Claude" (5 min), "Get started in Claude Cowork in three steps" (4 min), and "Getting started with connectors" (4 min). The others are "Choosing between Claude Cowork or Chat" (5 min), "Choosing a Claude model for knowledge workers" (7 min), and "Intro to Projects" (7 min).